**Signs that an nf-core test run finished**

Two pieces of evidence show whether a pipeline's small-data test completed. The log file `.nextflow.log` should contain the text "Pipeline completed successfully", and the MultiQC report should be present in the test output directory.

```bash
grep "Pipeline completed successfully" .nextflow.log
ls test_output/multiqc/multiqc_report.html
```

A failed test sends the user to `references/troubleshooting.md`. These are the verification commands for Step 3 of `nextflow-development`, the nf-core pipeline skill in the Bio-Research plugin from Anthropic's knowledge-work-plugins repository.